Given a nested entry in the settings file of a self-hosted Claude Managed Agents server, you can work out both its key and, if it has one, its environment variable.

```yaml
health:
  check_interval: 60s
```

Join the nesting levels with dots to get the key, `health.check_interval`. To get the variable, write the key in capitals, swap the dot for a double underscore, and put `CMA_` in front. The single underscore already in the key stays as it is, and the result is `CMA_HEALTH__CHECK_INTERVAL`.